Getting accurate bids on a renovation calls for a document that tells contractors the style, the chosen materials with their specs and sources, how the budget splits by category, which items are must-haves and which are flexible, and what questions they should answer. That information is often spread over a spreadsheet, inspiration images and a style guide. Merging those different formats into one structured contractor brief is something Claude can do on request.